**What the Observability Agent does in DevOps workflows**

The Observability Agent, recipe 02 in the Claude Agent SDK part of Anthropic's claude-cookbooks repository, lists three operational capabilities alongside its Model Context Protocol (MCP) server connections. Real-time monitoring covers CI/CD pipeline analysis and failure detection. Intelligent incident response means automated root cause analysis. Production workflow automation spans the path from monitoring to actionable insights.